**Q: Our dashboard asks for per-user Claude Enterprise cost right up to the current moment, and the most recent hours always seem low. How should I pick the end time?**

End the range at or before the export timestamp. The legacy `GET /v1/organizations/analytics/user_cost_report` response includes `data_refreshed_at`, the timestamp of the export it was served from. It acts as a watermark, and data later than that point is incomplete. For stable results, set the `ending_at` query parameter to the `data_refreshed_at` value or to an earlier time.

Even figures before the watermark can still be revised as late events arrive and reconciliation runs, until about 7 days after the end of the calendar month in which the usage falls.